Rather than editing an application by hand when adopting a newer Claude Opus model, for instance one deployed on Microsoft Foundry, you can let Claude Code carry out the code migration. The instruction is a single line that states the goal in plain words and begins with `/claude-api`:

```text
/claude-api migrate this project to the latest Claude Opus model
```